How long can an HVAC dispatch assistant keep answering technicians after Anthropic loses the ability to write to the company's Amazon S3 bucket? Its developer needs that figure to set the paging severity.

For a workspace on Enterprise Frontier Safeguards (EFS), currently in beta, whose customer-owned bucket holds Sealed Safety Data, requests continue to work during a grace period of up to 24 hours. Once it ends, Anthropic might refuse requests to the workspace.

Both qualifiers matter for the alert. "Up to" makes 24 hours a ceiling, so a full day can't be counted on, and successful responses early in an outage prove nothing about the bucket. The alert should fire when new objects stop arriving under `slab/` or `safeguards-data/slab/` while requests are being sent, and the responder should restore the bucket as soon as possible.